Nothing beat the existing setup. A developer tested models, effort levels, thinking settings and other changes for a library catalog search helper on the Claude API, and every alternative was either slower, below the quality bar or over the cost limit. There is some pressure to recommend at least one tweak.

A measured latency search, which compares many changes on an eval, has a finding for this outcome. It chooses two results: the fastest eligible setup that costs no more per task than today, and the fastest eligible setup within the cost limit. The baseline, meaning the current setup, runs in every pass and can take either place. When it is both results, the finding is "no changes recommended". The catalog helper's report still lists whatever went untested, each item with its expected size and the cost to test it.